The Juro contracts listing in the Claude marketplace names seven tools that Juro's MCP server provides to Claude for contract work. In the order the listing gives them, the tools are `create-contract`, `download-document`, `fetch`, `graphql-search`, `request-upload-url`, `update-smartfields` and `upload-document-version`. Juro's MCP server is the connection through which Claude users reach contract intelligence from Juro.